A deal team associate notices that her acquisition profiles keep running onto a third page and wants to find the cause. The Corporate Development (Corp Dev) reference in S&P Global's tear-sheet skill names one: bullets in Strategic Fit Analysis "frequently balloon to 5-7 sentences per bullet," which it calls the primary driver of page 3 spillover. Its rule is 2-3 sentences per bucket, described as "a hard constraint, not a suggestion." The buckets are Customer Overlap, Technology / Product Complement and Competitive Displacement. Each bullet should put the insight first and then support it with one specific data point. When a bullet passes 3 sentences, the excess detail moves to Integration Considerations, a later part of the same tear sheet.